The `x-api-key` header with an Admin API key has no use on the Workload Identity Federation (WIF) endpoints of the Claude Admin API. Service-account, federation-issuer and federation-rule requests do not accept such keys for writes or for reads, so even a plain list call needs another credential. That credential is an OAuth bearer token with the `org:admin` scope, which Anthropic grants only to users and service accounts that hold the admin role.